Too high by 2.8× in one case, too low by about 2× in another: estimates of what an untested Claude tier and effort setting will cost have missed both ways. The high miss came from borrowing the token profile of an incumbent running at higher effort, which inflates a candidate by roughly the effort ratio, and matching effort showed the candidate was actually the cheaper one. The low miss came early in one program, and low estimates prune too few cells. Both are cost projection errors in the model × effort walk.